# Troubleshooting: Claude Tag won't use my personal connectors because Claude Opus 5 is off

**Applies to:** Claude Tag (Claude in Slack) working in a channel, on tasks that need a personal connector. Personal connectors are the ones you set up on your own claude.ai account, which Claude can use for your tasks in a channel once you allow it.

**Symptom.** You mention `@Claude` in a channel with a request that needs one of your personal connectors. Claude declines and explains that your Claude organization has turned off Claude Opus 5, which it needs to use personal connectors in Slack. Other requests in the channel still get done.

**Cause.** Claude runs checks on tasks that use personal connectors, and it runs those checks with Claude Opus 5. The model therefore has to be on for the organization even if your thread runs on a different model. On the Enterprise plan, admins can turn a model off for the whole organization. For as long as Claude Opus 5 is off, Claude turns down personal-connector tasks and continues with other work in the channel.

**Fix.**

1. Ask your admin to turn Claude Opus 5 back on for the organization. This is the person who manages the organization's Claude account at claude.ai, and often not your Slack administrator.
2. Once the model is on, return to the thread and ask Claude again.

**What stays the same.** Your thread continues on the model it was already using. Turning Claude Opus 5 back on doesn't move the thread to that model.